A security reviewer is told that a new agent can execute whatever code it decides to write. He asks what stops that code from contacting some outside server or poking at the company's other internal services.

Because agents run arbitrary code, the Kubernetes tier of the Claude Agent SDK hosting cookbook (anthropics/claude-cookbooks) pairs two controls. The first is an egress proxy, a service through which agent pods reach Anthropic's API. The second is a Kubernetes NetworkPolicy that blocks all outbound traffic from agent pods except to the egress proxy on port 443 and to DNS on port 53. Together they ensure agent pods can reach `api.anthropic.com` and nothing else. An attempt to reach the internet, other services or other namespaces is dropped at the network level. Enforcement depends on the cluster's network plugin: kind's default, kindnet, doesn't enforce NetworkPolicy, so `kind-quickstart.sh` installs Calico.